In a sports-statistics app, Claude writes and runs code to crunch match data. The developer is about to reword the system prompt, knows this will cost a cache hit, and worries that the working state of Claude's code sandbox is tied to the cache as well.

The two aren't linked. The Claude API's code execution tool has a container, and container state is independent of the prompt cache. A cache hit or miss tells the developer nothing about the container, and the container's state tells him nothing about the cache.

Caching does touch code execution in one other way. When a request already has at least one `cache_control` marker, the API automatically places a breakpoint on a server tool's result, including code execution's, before the next iteration of the agentic loop. That breakpoint always uses the 5-minute TTL, and its writes appear in `usage` under `cache_creation.ephemeral_5m_input_tokens`.